Hannah fixed a bug in her podcast-transcript tool, closed the Claude Desktop window, opened it again, and saw the same bug. She reread the code three times before suspecting that her edit had never been loaded.

Her tool is a Model Context Protocol (MCP) server, and changes to its code are tested by restarting the MCP client. For Claude Desktop, that means fully quitting the app and reopening it, because closing the window is not enough. Configuration changes, such as an edit to `claude_desktop_config.json`, also call for restarting the MCP client.

Quitting and relaunching after each small edit slows a working session. For quick iteration during development, Hannah can use the MCP Inspector, an interactive testing UI that connects to stdio or Streamable HTTP servers and invokes their tools. She can then return to Claude Desktop, with a full quit and reopen, to confirm the fix there.